How little can you specify when mounting a GitHub repository into a Claude Managed Agents session (beta)? The token, the clone directory and the branch or commit are all optional, as `authorization_token`, `mount_path` and `checkout`. What cannot be dropped is the repository address and the resource kind, namely `url` and `type`, with `type` fixed to `"github_repository"`. A Python resource using all five fields looks like this:

```python
{
    "type": "github_repository",
    "url": "https://github.com/org/repo",
    "authorization_token": "ghp_your_github_token",
    "mount_path": "/workspace/repo",
    "checkout": {"type": "branch", "name": "main"},
}
```